The Claude Tag API lets your own code read and replace the GitHub repositories of a Claude Tag Bundle. Those repositories become available to Claude in each place in Slack where the Bundle is attached, so each team can have Claude work with its code. The API is a beta feature, identified by the beta header `experimental-claude-tag-2026-10-21`, and only Claude Enterprise organizations can use it.